**`SendMessage` results when a subagent writes to another session**

`SendMessage`, the Claude Code tool for messaging another session, changed its result text in version 2.1.248 (August 27, 2026). When a subagent used it to contact a different session, the result now noted where any answer would go: to the conversation of the parent session, not to the subagent that sent the message.